Centralized management in Claude Enterprise adds two roles for the parent organization, which represents a company across its Claude Enterprise and Claude Platform organizations. Parent organization owners can manage everything at the parent level, including who holds the owner and admin roles. Parent organization admins can manage everything except those role assignments. The parent's console at admin.claude.com shows every organization under the parent in one place.